# Controlling what Claude Code may do

Claude Code edits files and runs commands, so it has controls that decide when it must stop and ask. They work at three levels: the mode, the stored rules and hooks.

**Permission modes** set the general behavior. Shift+Tab cycles through them.

- `plan` is read-only. Claude Code proposes a plan and waits for approval.
- `manual` asks before risky edits or commands.
- `acceptEdits` lets file edits go through and still asks before running commands.
- `auto` approves actions automatically, with a safety check in the background. It is available on supported models, unless the organization has turned it off in managed settings.

**Approvals** answer individual prompts. By default an approval lasts only for the current session, which is why a command approved yesterday triggers a prompt again today. There are three ways to make an approval persist. You can choose "always allow" at the prompt, add the pattern to `permissions.allow` in `.claude/settings.json`, or run `/permissions` and manage the rules interactively.

**Hooks** are shell scripts that fire on events: before a tool runs, after a file edit, or when Claude is waiting on you. They can block edits to protected paths, run a linter after every edit or post to Slack. A common first hook is a Notification hook, which pings your desktop when Claude needs input.

Consider a developer who is refactoring a service. She reviews the approach in `plan`, switches to `acceptEdits` once she agrees with it, stores her test command under `permissions.allow` so that it stops prompting, and uses a hook to keep one protected directory from being edited.